**Q: A subagent in Claude Code stopped producing output partway through. Will it sit there forever, or does something time out?**

A limit was introduced in Claude Code 2.1.113, released on April 17, 2026. That release made subagents that stall mid-stream fail with a clear error after 10 minutes. Before the change, a stalled subagent could hang silently, leaving no message about what had happened.

The 10-minute figure applied to subagents whose stream stalls partway through a response. If yours hangs well past that point with no error, check `claude --version` to see whether the installation is older than 2.1.113.